Results of up to 8 MiB are what servers need memory for once self-hosted Claude Managed Agents 0.20.0 runs without the old cap on stored MCP results, which was 100 KiB. If you came from 0.16.0 or earlier and might still go back, hold on to that cap, since an oversized result can permanently end its session following a rollback. Until you have committed to 0.20.0 and have the memory, deployments whose agents use MCP servers should set `mcp.max_result_bytes` to `102400`.